Reviewing failed cases has become guesswork for a developer whose Claude-powered agent books meeting rooms by clicking through a web portal. Each eval result lists names like `step_4.png`, with no picture of what the agent saw on screen.

The `/claude-api hillclimb` workflow, which improves an app round by round against a fixed eval, asks that a human reviewer can see the artifact itself. This applies to any flow that consumes or produces visual or structured material: input images or PDFs, computer-use screenshots, generated HTML, SVG or plots, and files the model wrote.

With the full report viewer, artifacts render in the Transcripts tab. The viewer has prebuilt slots, so the eval runner only fills in an `attachments` list on the result row or trace turn. When the full viewer isn't in use, the reviewer opens each file from its referenced path.